**Added telemetry keys by profile and the Claude for Government sign-in vanished**

*Q: I set up a test machine for Claude for Government through Claude Desktop's configuration window, and it worked fine. Then I pushed a small managed profile with only an `otlp*` telemetry key. I figured the profile would just add to my local setup, but now only the claude.ai sign-in appears. Why?*

A: The profile doesn't add to your local setup. A managed profile that sets a key such as `desktopHome` or an `otlp*` telemetry key, without `bootstrapUrl` (the address that tells the app where to reach Claude for Government), leaves Claude Desktop showing only the claude.ai sign-in screen. This happens even on a device you configured in the app's window. Either add `bootstrapUrl` to the profile or remove the profile, then fully quit the app and reopen it.